Rui has cloned a workshop sample to learn how an incident-response agent avoids chasing scary but harmless log lines, and he wants to know where the project writes down which lines those are. In "Ship Your First Managed Agent", a workshop sample in Anthropic's GitHub repository anthropics/cwc-workshops, the answer is the file `memory-seed/known-noise.md`. It is sample seed content for the SRE agent that the workshop builds on Claude Managed Agents for a fictional e-commerce stack. Under the heading "Known noise", the file opens with the line "Things that look alarming in the log and are not the cause of anything:" and then lists them. The stack is fictional, so the entries describe the workshop's invented services. The sample is not maintained and is not accepting contributions.